An MCP server that lists 300 tools cannot be wrapped in full for one agent in Claude Managed Agents (beta). A server does not count as a single item: every tool wrapped as a custom tool takes its own slot, and the built-in agent toolset takes one additional slot. The total may not exceed 256, so the list has to be trimmed to the tools the agent should use. The limit belongs to the agent's `tools` array.